At a fitness studio, members attend remote classes through the studio's own Mac app. An instructor reports that she cannot begin her class from the app. The freelance programmer who maintains it wonders what is specific to opening a meeting as its host.

The app embeds the Zoom Meeting SDK on macOS. According to the troubleshooting guide in the Zoom plugin for Claude, the item to validate for the start path is the host token, written `ZAK`. The guide ties this check to starting a meeting, which is the step failing for the instructor.

The programmer therefore validates the `ZAK` used when the instructor starts her class. The same category in the guide, join/start flow errors, lists two further checks he can run alongside it: the signature's freshness and role, and the mapping of meeting identifier and passcode.